**What does each item in a Claude Message Batch have to contain? Python SDK, first time trying this.**

Every item holds two things: a `custom_id` that identifies the request, and a `params` object with the same request parameters as the standard Messages API. Batch processing in the Anthropic Python SDK lives under `client.messages.batches`, and you submit the list as `requests` to `create()`:

```python
from anthropic import Anthropic

client = Anthropic()
client.messages.batches.create(
    requests=[
        {
            "custom_id": "my-first-request",
            "params": {
                "model": "claude-opus-5-6",
                "max_tokens": 1024,
                "messages": [{"role": "user", "content": "Hello, world"}],
            },
        },
    ]
)
```

Note that `model`, `max_tokens` and `messages` go inside each item's `params`.